`oauth2_jwt_bearer` is one of four credential types that the Claude Tag API can add to a Bundle. The API is in beta and open only to Claude Enterprise organizations. For this type, Claude Tag creates a JSON Web Token (JWT), signs it using RS256, and trades it for an access token, following the exchange described in RFC 7523. The resulting access token is placed in the `Authorization` header of Claude's request. If Claude had already set its own `Authorization` header on a matching request, Claude Tag removes that one.